`Invalid claude_gen_file_id format` comes from the Claude Compliance API's generated-file endpoints (`/v1/compliance/apps/chats/generated-files/*`), and `Invalid claude_file_id format` comes from its file endpoints (`/v1/compliance/apps/chats/files/*`). Both are 400 `invalid_request_error` messages saying that the ID in the path is not in an accepted form. When the endpoint is already the right one for that ID, the explanation is truncation or alteration of the value. Copy the ID again from the response that returned it.